# Questions on subscribing and paying for Claude Models on Google Cloud (Anthropic managed)

**Who sends the bill?**
Charges for calling Claude through this service appear on your Google Cloud bill, because billing runs through Google Cloud Marketplace. Anthropic doesn't issue its own invoice for this usage.

**Is the usage during setup free?**
No. A test request sent to confirm that the setup works is billed like other usage, and prompts typed into Claude Code are billed as well.

**We have an existing discount. When should we raise it?**
Raise it before you begin setup, with either your Anthropic account representative or your Google Cloud account representative. Discounts can't be applied to past usage, so one arranged later won't cover what you have already used.

**Does every developer subscribe in Google Cloud Marketplace?**
No. Subscribing is the start of a one-time project setup that an admin usually performs. That setup ends with the admin copying the workspace ID, a value starting with `wrkspc_`, and passing it to developers. A developer whose admin has finished only needs to ask for the ID and then set up their own access.

**A second Google Cloud project needs Claude. Do we subscribe again?**
No. The Marketplace subscription is made once. In the additional project, go through Anthropic's "Set up your account" steps again, starting from step 2.